Customers of a photo-printing shop already have passwords, and the developer adds a "Connect Claude" link on the settings page that attaches Claude to whichever account is logged in.

A plain link is unsafe for Sign in with Claude (beta). Someone can trick the customer's browser into logging in to the wrong account, for instance through an emailed sign-in link. If Claude gets linked there, the customer's later sign-ins lead to that account.

Begin Step 1, the redirect that starts the sign-in, from a `POST` form. Cover it with cross-site request forgery (CSRF) protection, using a token tied to the session. Display the account's verified email address on the form so the customer can see which account is being linked, and prevent other sites from showing the form in a frame.